The worker is the program you run for a self-hosted sandbox in Claude Managed Agents (beta). It executes the agent's bash and file tool calls on your machines and returns each result. It is also able to serve custom tools. The worker does not host the model: Claude keeps running on Anthropic's side, where it determines the next tool to call.